The bootstrap guide in Anthropic's claude-for-msft-365-install plugin advises choosing a per-user config mechanism for the Claude Office add-in by what it has to carry. It lists extension attrs (flat per-user strings) as good for token rotation and region overrides, and as less work when only `gateway_token` changes per user. It lists the bootstrap endpoint, an admin-hosted HTTPS service, for `mcp_servers`, `skills` and anything structured. Its example is a Linear MCP server for one team and a Jira one for another.